"Low Accuracy" is the troubleshooting entry in the mcp-builder skill's evaluation guide (Anthropic's anthropics/skills repository) for the case where many MCP server evaluations fail. It lists five actions: review the agent's feedback for each task, check whether tool descriptions are clear and comprehensive, verify that input parameters are well documented, consider whether tools return too much or too little data, and ensure error messages are actionable.